**Did a failed attach save anything?**

After an Admin API attempt to link a Google Cloud Storage bucket to a workspace fails, read the `message`. For attach errors such as `storage_verification_failed`, `storage_not_attachable` and `approval_required`, nothing was changed unless that text lists saved changes. When verification is the problem, the instructions are in `error.details.failed_checks`, and registering a different bucket should wait until you have contacted the Anthropic account team. In the Enterprise Frontier Safeguards beta, that case is identified by `storage_verification_failed` in the field `error.details.error_code`.